A Claude API request to Claude Sonnet 5 that says nothing about how deeply to think runs at the `high` level, and Claude Code starts from that same default for this model. The setting involved is the `effort` parameter, which guides Claude Sonnet 5's adaptive thinking (the model deciding how much to think). An application with several workloads should pick an `effort` level for each of them.